**Q: I assume I still have to write the MongoDB queries myself when I use the MongoDB Atlas plugin for Claude. Right?**

No, you work in natural language. According to its Claude marketplace listing, the MongoDB Atlas plugin connects to any MongoDB cluster or Atlas project, and you describe what you want in ordinary words. Through that connection you can run queries and aggregations, inspect schemas and indexes, and read or write documents. A request to see a collection's indexes, for example, can be phrased as a plain sentence to Claude.